**Reply length in multi-turn agents: how to measure a cut**

Reply shortening in a multi-turn Claude API agent saves output tokens, but its effects do not stop at the turn where it is applied. The user now sees something different, and that can change what happens in the turns that follow. Measuring the change therefore calls for a particular kind of eval, one in which the user turns respond to the agent's replies, so that the later course of the conversation reflects the shorter text.